On Claude Models on Google Cloud (Anthropic managed), adding and attaching a Google Cloud KMS key as a customer-managed encryption key (CMEK) follows the Claude Platform steps, with no procedure of its own. That means adding the key under **Encryption keys** in the Claude Console, clicking **Verify**, and attaching the key to a workspace, which is permanent. You open the Claude Console from Google Cloud, and you need the `roles/claude.admin` IAM role instead of Organization Admin.